Staff at Marcus's agency have no administrator rights on their computers, and as the endpoint engineer he has to get Claude Desktop onto all of them, connected to Claude for Government. Walking from desk to desk with an admin password won't scale.

Deploying to the fleet is the option for a production rollout. A device management system, for example Intune, Configuration Manager, or Jamf, installs Claude Desktop with elevated rights, so end users need no administrator rights to install it. The same system pushes the bootstrap address as a configuration profile. That address, the `bootstrapUrl` setting, tells the app where to reach Claude for Government. It is identical for every device and user in the agency and carries no credentials or user information, so Marcus can push one profile everywhere. The profile also hides the claude.ai sign-in option on those managed devices.